Live traffic for a birdwatching identification app runs cleanly across several Claude models, yet `prefix_diff.py`, the script that compares request pairs for edits that would invalidate thinking blocks, keeps flagging the handoffs. Should the developer fix all of them?

Not before sorting them. The script generally doesn't know which models read each other's thinking blocks, so it can flag pairs that are fine:

- **The first switch** between models with their own `system` or `tools`. Confirm it with the preserved-thinking probe, because the Claude API may accept it.
- **A return that replays new blocks from the other model.** Confirm this with the probe too.
- **A pair that differs only in omitted `role: "system"` messages**, left out for a model such as Claude Sonnet 5 that doesn't accept them. This is not a finding.

Treat the first two as real breaks only once the probe confirms them.